A `400 Bad Request` on Streamable HTTP is not by itself a reason for a Model Context Protocol (MCP) client to fall back: after trying a modern request, the client examines the response body first. Over stdio the test differs, with a `server/discover` probe and a fallback whenever the error is not a recognized modern one. These transport-specific steps serve clients that need both modern servers (revision `2026-07-28` and later) and legacy `initialize`-based servers (`2025-11-25` and earlier), and they determine the server's era.